A fleet manager's agent fills in vehicle inspection forms on a web portal. Ticking "Lights working" by clicking sometimes unticks a box that was already set, and the fuel-type dropdown takes several fragile steps.

The `form_input` member of Claude's browser use tool (`browser_toolset_20260801` on the Claude API) sets a form element's value directly. It takes `target: RefTarget`, which is a reference to the element like those `read_page` and `find` return, along with `value` and an optional `tab_id`. `value` can be a `string`, a `number`, or a `boolean`.

A checkbox takes a `boolean`, so `true` states the wanted result whatever the box held before. A select takes an option's value or its visible text, such as `"Diesel"`. An odometer field can take a `number`. Your application's executor applies the value in its own browser and returns a short `text` acknowledgment.